**`claude-logo.svg`**

`claude-logo.svg` is the logo file for a Claude button built without HTML, such as in a mobile or desktop app. The Claude button starts sign-in or Linked billing in Claude Platform OAuth (beta). A button made with this file takes the same specified colors and sizes as the HTML one. If resized, its sizes scale together, apart from the border and focus outline. The logo should be hidden from screen readers, as the HTML version does with `aria-hidden="true"`, because the words already name the button.